**The `coordinator` multiagent type**

`coordinator` is the older type for the `multiagent` field of an agent in Claude Managed Agents (beta). Its shape is:

```python
{"type": "coordinator", "agents": [...]}
```

An agent configured this way delegates only to the agents named in `agents`. It cannot start workflow runs, which are background executions of a program that runs many agents in phases. That capability, called dynamic workflows, belongs to the newer `multiagent_20261001` type.